Claude Managed Agents, Anthropic's suite of APIs for building and deploying agents at scale, can be implemented by teams in three ways: as Claude-branded agents in their product, as an unbranded engine behind their own agent, or as internal agents. Notion took the Claude-branded route. Product manager Eric Liu said Notion's vision is to be the command center for agents, where teams use their favorite agent natively, and that people trust the intelligence of the Claude model and the experience.